**Building an MCP server or client with an officially provided library**

Whether the goal is an MCP server, such as one that gives Claude tools to read and edit documents, or an MCP client, an officially provided library exists for the job. Support is not limited to a single programming language: several are covered, Python among them. These libraries are the official SDKs of the MCP project, and Python developers use the MCP Python SDK.